Chapter 02 of Anthropic's financial services guide to building autonomous AI agents is titled "Why financial services institutions need AI agents (now)". It argues that most financial services teams are overwhelmed by manual work at the same time as they try to meet rising customer expectations, and that existing solutions aren't fitting the bill. In the chapter's account, the gap between what teams need to deliver and what their current tools allow keeps growing, and it is "costing more than just money."